**How many API calls does a four-minute tool need?**

Three are enough in the typical case, and two of them go out before the work is done. With `claude-opus-5-6`, the first carries the user's task and draws a `run_tests` call. The second immediately marks that call `status: "running"`, prompting Claude to mention the running tests and call the wait tool, `wait`. The application then holds back its answer to `wait` until the tests end. The third request pairs that answer with the test outcome. This sequence is the Claude API's async tools pattern.